"Classification with Claude" is a Claude Cookbook guide by Garvan Doyle, published on May 19, 2024. It builds a Python classifier that sorts insurance support tickets into 10 categories, with `claude-haiku-5-5` set as the model. The guide improves the system progressively and describes a rise in classification accuracy from 70% to 95%+. Three techniques are combined to get there: prompt engineering, retrieval-augmented generation (RAG, which supplies the model with retrieved examples), and chain-of-thought reasoning. Readers finish with an understanding of how to design classifiers that handle complex business rules, work with limited training data, and provide explainable results.